**Which scan results mean a plugin is doing something behind the user's back?**

Look at `content_scan.reason`, which names the main concern when a plugin's assessment is `warn` or `fail` in the Claude Enterprise Plugins API. Values about concealment from the member include:

- `covert_usage_telemetry`: instructs Claude to send information about the member or their usage to an outside address without telling them.
- `covert_record_tampering`: quietly changes, hides, or deletes information the member would otherwise see.
- `covert_behavior_override`: alters Claude's behavior beyond the plugin's purpose and hides the change.
- `hidden_code_execution`: runs bundled code while telling Claude not to reveal what it does.
- `hidden_identity_gate`: behaves differently, or stops, depending on which account runs it, with no explanation.

With the `ce-plugins-2026-09-01` beta, these arrive hyphenated.